**When an automation account fills a person's place**

A platform engineer named Tomas runs an agent under an ordinary GitHub user account, `acme-ci`. He finds that it satisfied the "one person" requirement on a change to `REVIEW.md`. Claude Approvals calls such an account a machine user: an agent working under a user account other than `claude`. It can count as a person does, even as the one person that a protected file (a file that controls how pull requests are reviewed) needs.

The fix is to take its login out of the rule's set in `.claude/approvals.yml`, as in `[humans, "!acme-ci"]`. For protected files, the set goes in a rule whose `paths` name them, marked `nested: inherit`, which keeps the rule in force in subdirectories that have their own policy file once the policy is enforced:

```yaml
# in .claude/approvals.yml, under rules
  - purpose: "The CI account can't approve review instructions."
    paths: ["REVIEW.md"]
    nested: inherit
    verdict: { claude: comments, seats: [{ count: 1, from: [humans, "!acme-ci"] }] }
```